**Q: My understanding is that ap-processor wants three earlier bills from a vendor before it codes one without asking me. Correct?**

Yes, with a second condition. The ap-processor skill in Anthropic's small-business plugin has a confidence threshold that tells Claude to code a bill automatically (assign its account, class and job) when vendor history agrees across at least three prior bills and nothing on the current bill contradicts it. Both parts must hold, so three prior bills that disagree with each other don't qualify, and neither does a new bill that conflicts with a consistent history. Every other bill goes on a "needs your call" list, where it carries a proposed code and one line of reasoning.